**Q: Our one and only tenant admin for Claude for Government left the agency, and nobody else can get into the tenant portal. Can an organization owner promote themselves?**

Owning an organization doesn't help here, because in Claude for Government the tenant administrator list is separate from organization roles and ownership doesn't put anyone on it. When the only tenant administrator leaves the agency or loses account access, the agency has to contact Anthropic to have a new tenant administrator appointed.

Once the new administrator is in place, they can add further tenant administrators on the Admins page of the tenant admin portal. That step is self-service, needs no action from Anthropic and takes effect immediately, so a second administrator is a simple way to avoid depending on one person.